Rafael, a database administrator at a ticketing company, wrote a reusable migration procedure for Claude Code. The core steps fit on half a screen, but he appended pages of notes on rare edge cases, and the main file has become hard to follow.

His procedure is a Claude Code skill, a folder built around a `SKILL.md` file, and that folder can hold more than one file. Detailed material goes in a `reference.md` placed next to `SKILL.md`, and `SKILL.md` links to it. Claude reads `reference.md` only when it needs that depth, so the main file stays short. Rafael moves the edge-case notes into `reference.md`, keeps the core steps in `SKILL.md`, and adds the link there. Routine migrations follow the short file, and the long notes remain available for unusual ones.